**Q: Claude Enterprise user cost report: can I break out Slack users and teams in one request?**

No. On the legacy `GET /v1/organizations/analytics/user_cost_report` endpoint, grouping by `claude_tag_user_id` (the Slack user ID that Claude Tag, or Claude in Slack, usage is attributed to) cannot be combined with `group_by[]=rbac_group_id`. It can't be combined with the `rbac_group_ids[]` filter either, so narrowing to one RBAC group (team) isn't a workaround. Send separate requests, each with an API key that has the `read:analytics` scope. The Slack-user request looks like this:

```bash
curl -G https://api.anthropic.com/v1/organizations/analytics/user_cost_report \
    -H 'anthropic-version: 2026-10-21' \
    -H "Authorization: Bearer $ANTHROPIC_API_KEY" \
    -d 'starting_at=2026-09-01T00:00:00Z' \
    -d 'group_by[]=claude_tag_user_id'
```